Henrik glances at the daily briefing on his tablet's home screen every morning and hasn't opened the Claude app in two weeks. Today the briefing is stale and reads "Update in Claude." It is a custom widget from Claude for Android, a beta feature on the Pro, Max, and Ultra plans.

These widgets depend on the Claude app being opened while online at least once a week. Otherwise a widget can stop getting new content from connected apps, Claude, or a scheduled task, and show that message. Henrik's habit should be to open the app with a connection at least weekly.

A stale widget doesn't mean his scheduled task has stopped. The task that produces the briefing keeps running until he deletes it, and each run counts toward his usage limits.